A build log from a brewery's inventory app was pasted into a public forum, and it contained a Claude access token. The developer wonders whether restricting callers by network address would help with tokens or only with API keys.

IP allowlisting (beta) handles both. On the covered Claude Managed Agents (beta) endpoints, it checks requests made with an API key and requests made with an access token from Workload Identity Federation, the other way an application can authenticate. A leaked key or token becomes much harder to use on those endpoints. For Managed Agents, this works only on the first-party Claude API.

The protection has a gap the developer must plan around. The allowlist should not be relied on to contain an agent that itself holds a Claude API key or Claude API access token. Keep both away from the agent, and do not store them in a vault for it either.